The pilot is over at a chain of veterinary clinics, and the receptionists no longer need their own rule for the company's appointment-notes plugin in Claude. The developer of the chain's staff portal wants a button that deletes the rule outright.

The Plugins API, which is available to Claude Enterprise organizations only, calls such a rule an installation setting. It controls who can use an organization-owned plugin, either for everyone or for one group. One request removes the setting held by one target:

```
DELETE /v1/organizations/plugins/{plugin_id}/installation_settings/{target}
```

For the receptionists, `{target}` is their group's ID, which begins with `rbac_group_`. To remove the plugin's organization-wide setting instead, `{target}` is the literal word `organization`. Any other value returns `400`. The portal authenticates with an Enterprise Admin API key that has the `write:plugins` scope. A member-owned plugin returns `404` here, because it has shares instead of installation settings.